**Design Note: One Embedding Function for Chunks and Questions**

The Claude Academy course "Building with the Claude API" builds retrieval-augmented generation (RAG) in Python around a function named `generate_embedding`. An embedding is text expressed as numbers, and this function appears twice in the pipeline.

The pipeline runs in five steps. The text is chunked by section, each chunk gets an embedding, and a vector store is created and filled with those embeddings. After that, the user's question gets an embedding of its own, and the store is searched for the most relevant chunks. Embedding therefore occurs at step 2 and again at step 4, with inputs of different shapes.

At step 2 the input is a list of strings, and all chunks are embedded at once:

```python
embeddings = generate_embedding(chunks)
```

At step 4 the input is one string, the question that the user asked:

```python
user_embedding = generate_embedding("What did the software engineering dept do last year?")
```

The course updated the function to accept both forms. Single-string support covers the query, while list support makes batch processing of the chunks more efficient.

This arrangement reflects what RAG does at its foundation. It turns text into numbers, stores those numbers efficiently, and relies on mathematical similarity to find relevant content for a question. Both the document's chunks and the question pass through the conversion to numbers, and step 5 then compares the question's embedding with the stored ones to pick the closest matches.